**Q: Which healthcare data sources can Claude connect to?**

Anthropic's healthcare solutions page lists four: the CMS Coverage Database, ICD-10, the NPI Registry and PubMed. These links are called connectors, and Anthropic presents its healthcare connectors as putting coverage policies, coding systems and clinical guidelines in one place. The sample prior authorization review on the same page shows three of them at work, with its audit trail citing the NPI Registry for the provider lookup, the ICD-10 database for code validation and the CMS Coverage Database for the coverage search.